**Finding a Java example of an MCP server over HTTP**

A Java developer who needs a Model Context Protocol (MCP) server that works over HTTP instead of STDIO, or who wants to see Resources and Prompts registered alongside Tools, can study a Spring AI sample that covers both. It is built on the WebFlux starter and relies on Spring Boot auto-configuration to define and register those capabilities. The sample is kept in the spring-projects/spring-ai-examples repository and is named `starter-webflux-server`.